**Five assumptions to drop when adopting Resumable Messages**

Resumable Messages lets a developer pick a Claude turn back up after its response pauses. It is in beta (header `resumption-2026-10-08`) and supports models such as `claude-opus-5-6`, `claude-sonnet-5-6` and `claude-haiku-5-5`. These assumptions don't hold for it.

1. *"Pausing is only a streaming concern."* Once a request enables the feature, it can pause whether or not it streams. A non-streamed response shows the unfinished block in `incomplete_content`, while a stream marks it with `"incomplete": true` on `content_block_stop`.

2. *"A turn is one request, so the cost estimate stays the same."* A resumed turn is made of several requests. The feature has pricing rules of its own that say how those requests are billed, and a cost model should be built from them.

3. *"The resuming request can be edited freely."* Rules govern which request fields may differ from one request of the turn to the next. Check a field against them before changing it mid-turn.

4. *"Batch jobs and threads need no extra thought."* Combining the feature with the Message Batches API, or with message threads, brings rules specific to each.

5. *"SDK and tool code carries over untouched."* Both have special cases. The SDK's streaming helpers move an incomplete block from `content` to `incomplete_content`. At a `tool_use` stop, earlier responses of the same turn can hold tool calls too, so the last response isn't the only one that matters.